**What a session log can and cannot show**

Someone building an activity view from a Claude Managed Agents session's events will find every tool call that ran, each with its normal events, but not the code that issued the calls. That code is a script written by the agent and run on Anthropic's servers, and it has no event of its own. The view can therefore list calls and their results but cannot display the script. This is how tool calls are made in a session with async tools, the create-only setting that lets the agent work while calls run.